**I'm moving to the Anthropic Python SDK and was about to add `anthropic-version` to every call by hand. Do I still need to?**

No, the Python SDK sends the `anthropic-version` header automatically. Its value is the API version that goes with the major version of the SDK you have installed. A request such as this one already includes the header:

```python
from anthropic import Anthropic

client = Anthropic()
client.messages.create(
    max_tokens=1024,
    messages=[{"role": "user", "content": "Hello, Claude"}],
    model="claude-opus-5-6",
)
```

An override is possible if you need one, but replacing default headers might lead to incorrect types and other unexpected or undefined behavior in the SDK.